**Supported formats and request limits for Claude vision**

Supported formats for Claude vision are JPEG, PNG, GIF, and WebP (`image/jpeg`, `image/png`, `image/gif`, `image/webp`); only the first frame of an animation is used. The request limits allow 600 images per API request, 100 for models with a 200k-token context window, and 20 per turn on claude.ai. Above 20 images in one API request, a lower per-image dimension limit covers every image. Request size limits, 128 MB on the first-party Claude API, can be reached before the 600-image count.